**Designing persistent memory for an agent with many users**

An agent that remembers things for many people accumulates entries from all of them. If those entries share one container with domain knowledge and project notes, they all count toward the same ceiling of 10,000 memories. Claude Managed Agents applies that ceiling to each memory store (beta) individually, so the recommended approach is to separate data by purpose. Each user gets a small store, shared domain knowledge gets another, and project-specific context gets a third kind. These smaller, scoped containers are called focused stores, and they lower the chance of hitting the ceiling.